**`Not executed: an earlier computer action in this turn failed.`**

This text is the answer that the tool runner in the Claude Python and TypeScript SDKs gives to skipped calls of the beta computer toolset. Once a computer call fails, the runner answers the later computer calls of that turn with it. Browser calls get a different text. If you write the loop yourself instead of using the tool runner, answer the skipped computer calls with exactly the same string:

```text
Not executed: an earlier computer action in this turn failed.
```